Brief-section-drafter, a skill for drafting sections of legal briefs in Anthropic's claude-for-legal repository, gives two reasons for flagging weak arguments. Asserting a weak argument without a flag, it says, erodes the lawyer's credibility with the tribunal. It also creates a candor problem under MR 3.1, which the skill summarizes as requiring a lawyer to have a basis in law and fact. The skill states its aim this way: "The draft should make the lawyer smarter, not confident about a bad position."